**Q: I connected my Claude account to Slack, so I assume that anything I ask Claude Tag in a group DM runs as me and counts against my seat. Right?**

Not in a group DM. When you work with Claude Tag in a Slack group DM (a direct message among several people), Claude acts with its own service accounts. The work bills to your organization rather than to your seat, even when you made the request.

What you describe is closer to a one-to-one DM with Claude. If you've connected a Claude account, a one-to-one DM runs on your own account instead of Claude's service accounts. The two kinds of direct message look alike in Slack, but Claude uses different accounts in each.